The head of sales asks Oluwaseun, an in-house lawyer at a medical supplies wholesaler, to forward the legal team's write-up of a customer's demand letter. Before sending it, Oluwaseun rereads the top of the document.

It was produced by `/demand-received`, a skill in the litigation-legal plugin of Anthropic's claude-for-legal repository, and its template carries a "Privilege inheritance" warning. The triage records a first-pass merit read and response posture, which the warning describes as attorney-client and/or work-product material. Distributing it beyond the privilege circle can waive protection over both the document and the reasoning inside it. Three examples are given: forwarding it to the business lead without marking, sharing it with the counterparty, and attaching it to an insurance tender without scrubbing. The warning says to store the triage with privileged matter material, mark it consistently with house privilege conventions, and make distribution decisions deliberately.